No network access and nothing outside a single directory: those are the limits under which Claude documents an accepted trial simulation in the Clinical Trial Forecast skill of the anthropics/life-sciences repository. Everything it works from sits in the sandbox, namely `brief.md`, `params.json`, `simulate.py`, `results.json`, `sim_report.md`, `run_log.txt` and the `figures/` folder. It can use Read, Write, Edit, Glob, Grep, and Bash running python3 with numpy, scipy, pandas and matplotlib. The prompt that sets up this environment is `sim_finalize.md`.